Before a study can begin from a generated draft protocol, eight things are required. A biostatistician must review it and validate the sample size, and clinical experts must review the design and endpoints. An FDA Pre-Submission meeting or IND/IDE (drug or device pathway) feedback is needed, as is institutional review board (IRB) review and approval. The sponsor completes all [TBD] items, legal and regulatory review and site investigator review take place, and the data safety monitoring plan is finalized. This checklist is in the completion summary of Anthropic's clinical-trial-protocol skill (anthropics/healthcare), which calls its output a draft for planning and discussion only.